For a line such as `Fixes SHOP-1A` to connect a pull request with its Sentry issue, the Sentry organization must have the GitHub integration added and the repository added to that integration. The Sentry autofix quickstart (anthropics/claude-quickstarts) includes this among its Sentry setup tasks. The same step records which Sentry project is involved: the demo app receives the project's DSN through an environment variable named `SENTRY_DSN`, and the quickstart's `.env` file holds the project slug under `SENTRY_PROJECT`.